Samuel's document-analysis service has layers that change at different speeds. The tools almost never change, the system instructions differ by customer, and the uploaded contract stays fixed for one session. He worries that a single marker for reusing Claude's work forces him to choose just one layer.

Claude prompt caching allows up to four cache breakpoints in total per request, which gives fine-grained control over what gets cached based on what changes in the application. Each breakpoint is a `"cache_control": {"type": "ephemeral"}` entry. Samuel can place one on his last tool, one on the system prompt's text block and one on the contract's block, staying within the limit. Because Claude receives tools, then system prompt, then messages, each breakpoint covers everything before it and is used only when that content is identical.